**Q: I came across "Omnisend MCP" while browsing Claude's plugins. What is it, exactly?**

Omnisend MCP is a listing in the Claude marketplace, at claude.com/marketplace/plugins/omnisend-mcp. The listing sums up its purpose in one line: "Build, analyze, and improve your Omnisend marketing." In practice that means working with Omnisend from inside Claude. The building side covers campaigns, automations and segments. The analysis side covers exploring your Omnisend data and asking Claude what is working and where customers drop off, and you can then ask what to improve next. The marketplace page has an "Add to Claude" button and names seven tools, including omnisend_create, omnisend_query and omnisend_update.